Writing cards for a flashcard app that drills engineers on cloud APIs, a developer reaches the deck about Anthropic's tools. One card asks how Claude's feature for running Bash and Python in a sandbox is classified under HIPAA, the US health information law, and the answer field is still empty.

The feature is the code execution tool, and its HIPAA status on Claude Platform is "Not eligible." The card should also state the scope: the status applies to the `/v1/messages` endpoint with the `code_execution` tool, which a request includes through an entry such as this one:

```json
{"type": "code_execution_20260521", "name": "code_execution"}
```

A companion card can cover zero data retention, for which the tool is also "Not eligible," with container data retained for up to 30 days.